"Better speed, sharper underwriting, more responsive claims service, faster turnaround times and greater confidence for the people and businesses we serve" is how AIG's leadership described what its AI workflows should deliver. Each workflow should also help colleagues work faster, smarter and more consistently while improving client experience and outcomes. The underlying test for AI work with partners like Anthropic is that it "has to create value for clients and colleagues." The speaker, quoted in Anthropic's case study "Reinventing commercial underwriting," was AIG President and CEO Eric Andersen.